Write a file to a Claude Managed Agents memory store (public beta), edit it twice, then delete it, and four immutable records result. The first has `operation` set to `created`, the next two read `modified`, and the last reads `deleted`. Deletion counts as a mutation just as creation and modification do. Each of these records is a memory version, which belongs to the individual memory (the text file) and has an ID that begins with `memver_`.